EDPB News, from the European Data Protection Board at `https://www.edpb.europa.eu/news/news_en`, offers two RSS feeds covering guidelines, opinions, enforcement summaries and binding decisions. The European Commission Press Corner offers RSS and email for press releases, speeches and Q&As on the DSA (Digital Services Act), the DMA (Digital Markets Act) and AI Act implementing acts, and it has narrower sub-feeds by topic. Both are listed as needing no authentication in the Regulatory Source Catalog for reg-feed-watcher, a skill in Anthropic's claude-for-legal regulatory-legal plugin, with URLs verified as of May 2026.